About one fetch in four failed with an error, no shell was available, and nothing dated later than March 17, 2026, could be retrieved. Results were also stripped of the article behind each task and of the benchmark's paper and dataset. Within those limits the agent issued between 12 and 33 searches per task, refused attempts included, using harness-hosted search and fetch tools over an Anthropic web index. This was the tool environment for Claude Sonnet 5.5, Claude Opus 5.5, Claude Fable 5.1, and Claude Fable 5.2 in Anthropic's November 2026 DeepResearch Bench II runs.